A freelancer maintains a language-tutoring side project and has just joined a logistics company's Claude Console organization to build a shipment-summary tool. Signing in again with `ant auth login` keeps putting him back in the tutoring project's workspace.

This is how profiles work in `ant`, the Claude API's command-line tool. Every sign-in is saved under a profile, and the profile remembers its organization and workspace and reuses them whenever you sign in under it later.

He has two ways to reach the company's workspace. One is to sign in under a new profile, which the sign-in creates when the name doesn't exist yet:

```bash
ant auth login --profile work
```

As this is the first sign-in for `work`, the browser asks for the organization and then the workspace. The other way is to change the existing profile's organization or workspace and then sign in once more.